"It gives Claude a new ability, so it goes with the other tools," reasons the developer of a podcast sponsorship marketplace, and he drafts a request with the Word document capability listed in `tools`. That is the wrong place for it.

In the Claude Messages API, Agent Skills (pre-built expertise for jobs like document creation) are declared in the `container` parameter, inside a list called `skills`. That list decides which Skills Claude can use. The `tools` array has a separate job here: it enables the code execution tool, which Skills require. The two arguments to `client.messages.create` in the Python SDK look like this:

```python
container={
    "skills": [{"type": "anthropic", "skill_id": "docx", "version": "latest"}]
},
tools=[{"type": "code_execution_20260521", "name": "code_execution"}],
```

His sponsorship proposal request keeps both arguments, along with a model that supports code execution, such as `claude-opus-5-6`.